**Routing Bedrock traffic to a different address**

Ingrid, a network engineer, has an internal endpoint at `gateway.example.com` that her colleagues' Amazon Bedrock requests should pass through. They use the `ant` CLI, the official Claude Platform command-line tool, which normally calls two Bedrock URLs: `https://bedrock.{region}.amazonaws.com/anthropic` for `beta:bedrock:*` commands and `https://bedrock-runtime.{region}.amazonaws.com` for the rest.

The setting she needs is `--bedrock-base-url`, also available as the `ANTHROPIC_BEDROCK_BASE_URL` environment variable. A single value replaces both of those URLs. `ant` uses it exactly as given, so the `/anthropic` path must be part of the value if the `beta:bedrock:*` commands need it at that address:

```sh
export ANTHROPIC_BEDROCK_REGION=us-east-1
export ANTHROPIC_BEDROCK_BASE_URL=https://gateway.example.com/anthropic
ant beta:bedrock:agents list
```

The general `--base-url` and `ANTHROPIC_BASE_URL` settings are not used for Bedrock requests.